Tracing a single Claude request made through Microsoft Foundry starts with the HTTP response headers. Support teams investigate across Azure systems and Anthropic systems, and they find a request faster when you hand over two header values together. One is `apim-request-id`, the Azure API Management identifier, and the other is `request-id`. Report the pair, since one alone is not what support asks for.